A mobile game studio sorts player reports into bugs, suggestions and praise. The team prototyped on an Opus model with fixed-shape replies and now wants to compare Sonnet and Haiku on the same job, provided the replies keep their shape.

Structured outputs, the stable Claude Platform feature that makes Claude's response follow a JSON schema, is available in both families. Four Sonnet models support it: `claude-sonnet-5-6`, `claude-sonnet-5-5`, `claude-sonnet-5` and `claude-sonnet-4-6`. Two Haiku models do as well: `claude-haiku-5-5` and `claude-haiku-4-5-20251001`.

For the comparison, the studio's Python SDK code calls `client.messages.parse()` with a Pydantic class as `output_format`, sets `model` to one of those six IDs, and reads each result from `response.parsed_output`. The older Haiku model is identified with its date suffix, `20251001`, which belongs in the ID.